**I use Claude in Word literally every day, so why did it log me out after about a month? I thought activity kept the session alive.**

Activity does not extend it. In Claude for M365, a sign-in with a claude.ai account expires 27 to 30 days after you signed in, no matter how often you use the add-in. The same applies when you sign in to an organization that manages the add-in from the Enterprise Admin Console. Once it expires, you sign in again.

The sign-in can also end before that window. Examples are the sign-in being revoked, or you signing out in another task pane that shares the same storage. A prompt roughly once a month is expected behavior.